**A 429 response and a single attempt in Python**

A 429 Too Many Requests response from the Claude API does not normally end a call at once. The Anthropic Python SDK tries again up to two times, for three attempts in total, unless an `x-should-retry` header says otherwise. It treats 408, 409 and 5xx responses, timeouts and connection errors the same way. An application with its own retry logic can limit each request to one attempt:

```python
from anthropic import Anthropic

client = Anthropic(
    max_retries=0,  # default is 2
)
```

The setting behind both behaviors is `max_retries`.